**`CLAUDE_CODE_DISABLE_1M_CONTEXT=1` at the 200K boundary**

`CLAUDE_CODE_DISABLE_1M_CONTEXT=1` makes Claude Code treat models that default to the 1 million token window, such as Opus 4.7 and later, as 200K models. What happens at 200K depends on auto-compaction. With it on, the session compacts at that boundary. With it off, the session stops there with the context-limit error. Setting the auto-compact window (how full the context gets before compaction) above 200K doesn't lift the hold, because Claude Code caps that window at the model's context window.

```bash
export CLAUDE_CODE_DISABLE_1M_CONTEXT=1
```